**Experiment Plan: Does a Faster Claude Support Chatbot Still Answer Well?**

**Question.** Our car insurance chatbot uses retrieval-augmented generation (RAG) and a quote tool, and its replies feel slow. Can we speed it up while still meeting our quality benchmarks?

**Trial A.** Keep the current model and lower its effort level. This trial runs first because reducing effort is the initial way to get faster replies, ahead of changing models.

**Trial B.** Run this only if RAG, tool use or long prompts leave replies too slow after Trial A. Switch to Claude Haiku 5.5 at `low` effort, where that model is fastest. The `low` setting suits chat and short tool tasks.

**Quality checks for each trial.**

1. *Query comprehension accuracy, 95 percent or higher.* Review a sample of conversations and decide whether Claude read the customer's intent, the critical next steps and the shape of a successful resolution correctly.
2. *Response relevance, 90 percent or above.* Rate how well each reply addresses the specific question or issue. Use LLM-based grading, in which a language model assigns the ratings, to cover volume.
3. *Response accuracy, 100 percent.* Compare statements of general company and product information with the text Claude had in context.
4. *Content generation effectiveness, 100 percent.* Check that Claude recognized when a quote was called for, and that the quote was relevant and accurate.

**Reading the results.** With 200 sampled conversations, comprehension passes at 190 correct readings. With 200 rated replies, relevance passes at 180. Checks 3 and 4 allow no misses, so a single wrong quote puts a trial below target however quick its replies were.